**Per operating system values in an MCP server entry**

**Per operating system** is the part of an MCP server entry in the Enterprise Admin Console for Claude Desktop 3P that holds macOS and Linux values. It covers **Headers helper script**, **Environment helper script**, **Command**, and **Arguments**. The Windows value goes in the entry's own field. Then click **macOS** under **Per operating system** in that same entry and enter the whole macOS value in the field with the same name. Repeat under **Linux** for Linux devices.